**We have one Claude Console OAuth app for signing in with Claude on our site and another for Linked billing. Which one backs sign-up from our connector?**

Open the app that your product already uses for signing in with Claude. Having a separate app for Linked billing doesn't change that choice. Sharing the sign-in app between product and connector matters because each app gives a person a different identifier (`sub`), and two apps can produce two accounts. The other case applies to teams whose product doesn't support signing in with Claude yet: they create a new app, and it should be a confidential client. Sign-up from a connector is part of a beta feature.